`age -d` decrypts a self-hosted Claude Managed Agents database backup during a restore, and the restore commands pipe its output into `pg_restore`. Use version 1.4.0 or later of the `age` encryption tool.

```bash
age -d -i cma-backup.agekey cma_server-<old-version>.dump.age
```

Here `cma-backup.agekey` stands for the backup key and `cma_server-<old-version>.dump.age` for the backup file. Both were created when the database was backed up, and each name is replaced with the file's real path.